**Leaving notes for whoever inherits a deploy shortcut**

An operations lead is handing a Claude Code deployment shortcut to a colleague who has never seen it. He wants the file itself to say how to call it and what must be set up first. For slash commands (Markdown prompt files run as `/name`), the command-development skill in Anthropic's plugin-dev plugin recommends four documentation habits: add comments that explain complex logic, show usage examples in comments, list requirements and dependencies, and version commands by noting breaking changes.

The skill's example places an HTML comment directly below the YAML frontmatter, with Usage, Requires and Example lines:

```markdown
---
description: Deploy application to environment
argument-hint: [environment] [version]
---

<!--
Usage: /deploy [staging|production] [version]
Requires: AWS credentials configured
Example: /deploy staging v1.2.3
-->

Deploy application to $1 environment using version $2...
```

The colleague can read the accepted environments, the AWS dependency and a sample call in three lines.